**Two inputs behind Claude's choice to use a tool**

A user writes, "Schedule a 30-minute sync with alice@example.com and bob@example.com on Monday, March 30, 2026 at 10am." The same Claude Messages API request describes a tool as "Create a calendar event with attendees and optional recurrence." From those two pieces, the request and the description, `claude-opus-5-6` determines that a call to `create_calendar_event` is needed. The tool's definition reaches the model next to the user message, in the request's `tools` array, passed in the Python SDK as `client.messages.create(..., tools=tools, messages=[...])`.